When a single workspace needs to join the workspace list of an organization's OpenTelemetry destination, the Claude API handles it with a POST request whose path holds the destination's ID followed by the workspace's ID:

```
POST /v1/organizations/telemetry_destinations/{destination_id}/workspaces/{workspace_id}
```

Each call adds exactly one workspace to that telemetry destination's list. The Organization endpoints of the Claude API name this operation Add a Telemetry Destination Workspace.